Connecting just the tools and data a task needs is one of two steps against instructions concealed in files, transcripts or web pages. The other step is to apply Anthropic's guidance on indirect prompt injection. Taken together, they form the guardrail called "protect against hidden instructions," which helps a Claude Platform offering stay non-promptable, meaning that the product restricts what end customers can send, see, or both.